An HVAC field-service assistant must cut a contractor's Claude billing link from server code when the contract ends. The developer wants to know which secret the offboarding job needs.

It depends on the route, and Claude Platform OAuth linked billing (beta) has two for the back end.

The unlink endpoint takes an access token for the app's operator service account, issued through Workload Identity Federation by a federation rule with the `workspace:developer` scope, which is the default. Checking a customer's link status uses the same kind of token, so a job that already does that has the credential.

The other route is a revocation request to `auth.claude.com`, which takes the app's client authentication: a client assertion, meaning a JWT for the app's **Expected audience**.

Unlinking stops new requests that bill the contractor until the app exchanges the code of a new approval.